**`~/.claude/rules/` in Claude Code**

The `~/.claude/rules/` folder holds user-level rules: personal markdown instruction files that Claude Code applies to every project on your machine. It suits preferences you want everywhere.

```text
~/.claude/rules/
├── preferences.md    # Your personal coding preferences
└── workflows.md      # Your preferred workflows
```

Shared rules kept here also load without approving external imports. That approval is required when a project's `.claude/rules/` symlinks to a target outside the working directory.